The `Content-Type` header of an upload or a `validate_archive` request to the Claude Enterprise Plugins API is checked for the charset it names. UTF-8, ISO-8859-1 and US-ASCII pass, and so does a header with no charset. Anything else is refused with status `400` and the error code `unsupported_charset`; resend the request without a charset or with one of the three accepted ones.